**Workshop lab: a first call with `fallbacks="default"` (Python SDK)**

*Goal.* Send a Claude Messages API request that the API retries on another model if a safety classifier refuses it. The feature is called server-side fallback and is in beta.

*Step 1: confirm the model.* The beta supports ten models:

| Family | Model IDs |
|---|---|
| Opus | `claude-opus-5-6`, `claude-opus-5-5`, `claude-opus-5` |
| Sonnet | `claude-sonnet-5-6`, `claude-sonnet-5-5` |
| Fable | `claude-fable-5-2`, `claude-fable-5-1`, `claude-fable-5` |
| Mythos | `claude-mythos-5-2`, `claude-mythos-5-1` |

This lab uses `claude-opus-5-6`.

*Step 2: run the call.*

```python
client = anthropic.Anthropic()

response = client.beta.messages.create(
    model="claude-opus-5-6",
    max_tokens=1024,
    fallbacks="default",
    messages=[
        {
            "role": "user",
            "content": "How do I prevent buffer overflows in C?",
        }
    ],
    betas=["server-side-fallback-2026-07-01"],
)
print(response.model)
```

*Step 3: find the opt-in.* Two arguments switch the feature on: `fallbacks` and `betas`. The method is `client.beta.messages.create`, and the beta name `server-side-fallback-2026-07-01` has to accompany each request, not only the first one a program sends.

*Step 4: read the output.* The printed value is the ID of the model that answered.

*Discussion questions.*

**Where does the code say which model to retry on?** Nowhere. The string `"default"` hands that choice to the API, which looks at the refusal's category and uses the model that Anthropic recommends for it. The program has no list of fallback models to keep current.

**Is an answer guaranteed?** No. When a category has no recommended model, nothing is retried and the request stays refused, so the program still needs a path that deals with a refusal.